**The client's record of started calls (Claude Managed Agents, beta)**

A started-calls record is a list that your own code keeps of each call it has begun in a session with async tools. After a reconnect, compare the calls that still look open against it. A call found in the record is never started again. If your code has the result, or gets it later, send it at that point. If the work was lost, send an error result whose text says that the outcome is unknown.